A support engineer at a tutoring company opens a ticket from a contractor that says only that the video calls built into the student portal "aren't working." There is no error text and no hint of where to begin.

The Zoom plugin, a partner-built Claude plugin in the anthropics/knowledge-work-plugins GitHub repository, has a reference for this moment. It is titled "Meeting SDK Triage Intake (What to Ask First)" and lives at `partner-built/zoom-plugin/skills/meeting-sdk/references/triage-intake.md`. The reference describes itself as the fastest way to turn a vague "Meeting SDK isn't working" question into an answer.

The intake is a list of questions to put to whoever reported the problem. The engineer can reply by asking for the platform and SDK version, the join or start role, the exact inputs, the symptom, and steps to reproduce with logs.